Grouping the legacy Claude Enterprise cost report by `cost_type` or `token_type` removes the request count: it cannot be attributed per component, so it comes back null, and the ungrouped response is the place to get it. Rows for sandbox and code-execution events, which show `product: null`, tally execution spans and not HTTP requests. The count lives in the `requests` field of `GET /v1/organizations/analytics/cost_report`, an endpoint that needs a Claude Enterprise plan and a `read:analytics` API key.